**AfterShip Post-Purchase: what the Claude plugin does**

AfterShip Post-Purchase is a plugin listed in the Claude marketplace under the tagline "Track shipments and returns with AfterShip context." A user connects their AfterShip data to Claude and then handles shipment and returns operations by conversation. Its marketplace listing describes two kinds of work: looking things up, and acting on what turns up.

On the shipment side, a user can chat to search shipments, review delivery status and tracking timelines, spot exceptions, and look up a specific order. Returns get similar treatment. The plugin lets a user review the details of a return or RMA (return merchandise authorization), and those details include how far the refund has progressed, the shipping status, which items were returned, and the outcome.

The second kind of work changes records. According to the listing, Claude can correct shipment records, retrack stalled parcels, mark a final delivery status, and move returns through approval, receiving and resolution. Two conditions come with these actions. The first is that Claude takes them with the user's confirmation. The second is scope: the listing says that they are "always scoped to your organization and your own AfterShip role." A user who finds a stalled parcel while reviewing tracking timelines can therefore ask for a retrack in the same conversation, confirm it, and have it carried out within the limits of their own organization and role.